**I spotted an unclear passage in the docs for Anthropic's C# SDK. Do I fix it in the GitHub repo?**

The contributing guide asks for an issue instead. The documentation for the Anthropic SDK for C#, the library that gives C# applications access to the Claude API, lives at platform.claude.com/docs/en/api/sdks/csharp. The CONTRIBUTING.md file in the anthropics/anthropic-sdk-csharp repository points readers to that address and gives a single route for documentation feedback: "To suggest changes, open an issue." To get the passage improved, file an issue that names the page on platform.claude.com and describes the change you would like to see.